The agent behind a music school's lesson planner is already defined, with the school's MCP tool server listed by URL. That server requires a login, and the developer has searched the agent definition in vain for a place to enter it.

Claude Managed Agents supplies MCP credentials at the session level. A vault contains credentials for MCP server URLs, and a session, meaning one run of the agent, attaches vaults through `vault_ids`. With `vault` already created and holding the credentials, the beta TypeScript call is:

```typescript
const session = await client.beta.sessions.create({
  agent: agent.id,
  environment_id: environment.id,
  async_tools: { type: "enabled" },
  vault_ids: [vault.id],
});
```

Since `vault_ids` is an array, one or more vaults can be attached. The agent's `mcp_servers` declaration stays free of authentication, and the stored `agent.id` is reused for each new session.